**Resolving `No valid Meta access token found` in the QuickDesign CLI**

If a QuickDesign CLI command prints `No valid Meta access token found`, the problem cannot be solved from the terminal. All subcommands under `quickdesign meta` require that the user's Meta (Facebook) account be connected to QuickDesign, and that connection is made through OAuth on the app side only. The QuickDesign skill instructs Claude to send the user to app.quickdesign.io/deploy-meta and to retry the command once the user has finished the step there called "Connect Meta".